**I like keeping a few "impossible" cases in my Claude eval, ones that no model or prompt has ever passed, as stretch goals. Good practice?**

Verify them before calling them stretch goals. A 0% pass rate across all variants more often points to a broken case than to a hard one.

The spot-check is quick: take the case's reference solution, its gold answer, and run it through the same grader that scores the model's output. Every case should ship with at least one gold answer that actually passes the grader. If the reference itself fails, or the case has no reference at all, nothing shows that a pass is achievable, and the zero tells you little about the model. Repair the case or its grader before reading the score as a capability gap.